# Getting Claude to read a PDF attached to an Outlook email

A PDF on an email has to be saved and then uploaded through the sidebar before Claude can work with it, because inline reading does not currently cover PDF attachments. Files in `.xlsx` and `.docx` format need no such step: with the email open, "What's in the spreadsheet on this email?" is enough. This is how Claude for Outlook (Pro, Max, Team, Enterprise, or third-party platforms; not Free) handles attachments. Version 137 or earlier of Chrome or Edge on the web, or of the WebView2 Runtime on Windows, may keep Claude from reading attachments.